`rate_limit_id` tells the Set Workspace Rate Limits endpoint of Claude Platform's Rate Limits API which rate limit group to change. When you take it from the organization rate limits endpoint's response, use the top-level `id` of the matching entry. The `rlg_` `id` nested inside the entry's `group` object is the wrong one. The Python SDK takes it as the first argument:

```python
client = anthropic.Anthropic()

entry = client.organization.workspaces.rate_limits.update(
    "rlt_01NwFawrTvAijwqn8AjKVBPS",
    workspace_id="wrkspc_01JwQvzr7rXLA5AGx3HKfFUJ",
    limits=[{"type": "requests_per_minute", "value": 2000}],
)
```